**Review comments: a summarization prompt for client-side compaction on Claude Fable 5.1**

A pull request adds compaction, meaning that a long conversation is condensed into a summary so that a new context window can carry on. The application's own code requests the summary from Claude Fable 5.1 with this instruction:

```text
Summarize the conversation briefly.
```

**Comment 1: say what must survive.** Claude Fable 5.1 responds well to an explicit statement of what the summary has to retain. Server-side compaction does that already, but this code compacts on the client, so the instruction is ours to write.

**Comment 2: state the format and the purpose.** The recommended text asks for the summary inside `<summary></summary>` tags and explains that a fresh context window must continue without redoing work or being given the constraints again.

**Comment 3: list the six items.**

1. Difficulties that arose and how each was handled or resolved.
2. Approaches that were raised, tried or set aside, with the reasons.
3. Whatever was requested, decided, agreed, ruled out or set as a preference, constraint or boundary, stated exactly.
4. The precise current state of the work.
5. Anything open, unresolved, promised or expected next.
6. Details that are hard to rebuild, such as names, numbers, dates, exact wording, links and references, kept exactly.

**Comment 4: "briefly" points the wrong way.** Replace it with the recommended sentence:

```text
Be complete on these even at the cost of length; keep everything else concise.
```

**Comment 5: treat the two speakers differently.** What the user said, asked for, shared or established should stay near the user's own words. The model's explanations and reasoning can shrink much further, down to what they concluded or produced, provided none of the six items is lost along the way.